A user naming a typeface, or a destination that has a documented brand font: these are the only grounds for Claude to switch fonts in a chart built with Anthropic's claude-tag-data-viz plugin. If neither condition holds, the text stays in Inter. The rule appears in the plugin's graphing skill, in the same step that covers inferring colors from context.